After a reorganization at a toy company, the packaging team's claude.ai project belongs to marketing instead of product design. The developer updates its code from `CC-2075` to `CC-4410` and then sees that last month's Claude Enterprise spend still appears under `CC-2075`. It looks like a failed update.

The report is behaving as designed. With project tags, a beta feature of Claude Enterprise, usage counts toward the value that the project had when the usage occurred. A project tag pairs a tag key, here `cost_code`, with a value. Everything staff did in the project while it carried `CC-2075` is counted under `CC-2075`, and usage after the change is counted under `CC-4410`. The developer should therefore set the new value through the Admin API at the time the budget changes hands, because timing decides where the spend lands.